**Q: Are Claude's browser use and computer use basically the same tool under two names?**

They're separate tools, built differently. The computer use tool consists of 17 tools. Through it, Claude receives desktop screenshots and uses the mouse and keyboard, so it works with coordinates and has image limits. The browser use tool lets Claude navigate, read and interact with webpages, and it has its own member tools and a `browser_state` block. Each tool comes with its own security considerations.

The differences carry into the beta toolsets in the Python and TypeScript SDKs. The SDK doesn't resize a computer toolset's images, and the API rejects an image over the model's limits. The state report, supplied through the `_browser_state` method in Python or `browserState` in TypeScript, belongs to the browser class only.